Seeing a hook execute and confirming that an MCP (Model Context Protocol) server and its tools are present call for different commands when testing a Claude Code plugin. For hook execution, use:

```bash
claude --debug
```

For servers and tools, use `/mcp`. Both recommendations appear in the testing phase, Phase 7, of `/plugin-dev:create-plugin`, the plugin creation command in Anthropic's plugin-dev plugin.